# Briefing: The March 2, 2026 Authorization Rule in the Zoom Meeting SDK for Linux

The Zoom plugin is a partner-built Claude plugin for planning, building and debugging Zoom integrations, kept in the anthropics/knowledge-work-plugins repository on GitHub. Among its files is a Linux reference for the Zoom Meeting SDK, a document covering dependencies, Docker setup and troubleshooting. That reference carries a notice headed "Authentication Requirements (2026 Update)".

**What the notice says.** The wording is: "Beginning **March 2, 2026**, apps joining meetings outside their account must be authorized." The requirement has a start date, and it is stated for one situation: an app entering a meeting that lies outside the app's own account.

**How an app can comply.** The reference names three options:

- The App Privilege Token, labeled OBF, which it marks as "Recommended for bots".
- The ZAK Token, which it glosses as the Zoom Access Key.
- The On Behalf Token, which it describes as being "For specific use cases" without listing those cases.

**What it means for bot builders.** A team whose Linux bot joins meetings outside its account is covered by the rule from March 2, 2026, and the plugin's reference points that team to the App Privilege Token (OBF).

**Where to read further.** The same reference links Zoom's official documentation at https://developers.zoom.us/docs/meeting-sdk/linux/, a headless sample at https://github.com/zoom/meetingsdk-headless-linux-sample, and an auth endpoint sample at https://github.com/zoom/meetingsdk-auth-endpoint-sample.